# Code review: enabling nested model access on a Claude Code self-hosted runner

A teammate proposes this command so that scripts inside a cloud session can run `claude -p`. The runner belongs to a self-hosted environment, a public beta feature on Team and Enterprise plans.

```bash
claude self-hosted-runner \
  --environment-secret-file /etc/runner/secret \
  --lock-to-account dev@example.com \
  --nested-model-access \
  --nested-model-call-budget 50
```

**Missing allowlist.** `--nested-model-allow <models>` is required with `--nested-model-access`. It takes comma-separated model IDs, can be repeated, and treats an ID ending in `*` as a prefix. The host's `availableModels` setting is no substitute, because the runner checks each call's model against the flag's list instead. Add `--nested-model-allow <model-id>` with your chosen ID.

**Effects of the access flag.** `--nested-model-access` is off by default and requires Claude Code v2.1.327 or later. Commands in the session call the model as the session's owner. Those calls can bill usage credits without asking, and they stay out of the session's record. Keeping different people's access apart requires running their sessions as separate Unix users.

**The budget counts calls.** Lowering `--nested-model-call-budget` from its default of `200` to `50` limits the number of model calls per session, and it doesn't cap spend. The count also starts over when the runner restarts or the session moves to another runner.

**Account lock.** A runner normally locks to an account on its first session. `--lock-to-account` locks it at startup instead, using an email address or `user_...` ID in the environment's organization. Confirm that this runner isn't expected to serve Claude Tag channel sessions: they have no account, so a pre-locked runner never picks them up.